`anthropic_beta_plugin_marketplaces` is a data source in the Anthropic Terraform provider. It lists plugin marketplaces and returns them in `items`, a read-only attribute that holds a list of objects, one per marketplace. The provider is beta pre-release software in public beta, so breaking changes may require configuration updates. Its only official source address is `anthropics/anthropic`, which `terraform init` installs from the Terraform Registry for a configuration that uses:

```hcl
source = "anthropics/anthropic"
```